**Halfway through a session the user switches modes. How do I tell Claude the new rules?** *Right now I rebuild `system` and resend everything. Claude Sonnet 5.5, Claude API.*

Use a mid-conversation system message. The Claude API supports changing instructions partway through a conversation with messages that carry `role: "system"`, and the feature includes `clear_at`.

Rebuilding the prompt has a cost on Claude Sonnet 5.5, which has preserved thinking. Each `thinking` block's `signature` records the top-level `system` prompt, the tools and every earlier message. A re-rendered system prompt counts as an edit, as does a per-turn reminder that you inject and later strip. Either one loses the reasoning after the edit point (`drop_block`) or fails the request (`error`). Anthropic's "Mid-conversation system messages and tool changes" page has the full write-up.